Ten to twenty documents is the materials target when a student sets up the law-student plugin from Anthropic's claude-for-legal repository, and more is considered better. Old exams, syllabi, graded essays, past outlines and the student's own papers all count toward the total. A student who shares nine or fewer can still use the skills, though the results will be thinner since less of that student's real work is available to pattern-match on. In that case the cold-start-interview skill marks the practice profile `LIMITED DATA`.